**`text` versus `cited_text` in Claude API citations**

`text` and `cited_text` play different roles in a Claude API response with citations. The `text` of a response block is Claude's own phrasing of a claim. The `cited_text` inside the attached citation is the original passage from the document. They need not match word for word, as this block from the Claude Cookbook citations notebook, which uses `claude-sonnet-5-5`, shows:

```json
{
  "type": "text",
  "text": "Points have an expiration period of 12 months from the date they are earned.",
  "citations": [
    {
      "type": "char_location",
      "cited_text": "Points expire 12 months after they are earned. ",
      "document_title": "Loyalty Program Details"
    }
  ]
}
```